**If I run the unit-economics skill from Anthropic's private-equity plugin on a deal, what do I get at the end? I need to know what to tell my team to expect.**

The skill, published in the anthropics/financial-services GitHub repository, specifies three deliverables. One is an Excel workbook containing the ARR (annual recurring revenue) bridge, the cohort matrix and a unit economics dashboard. Another is a summary slide with key metrics and benchmarks. The third is a list of red flags and areas for further diligence. Anthropic's repository states that nothing in it is investment, legal, tax or accounting advice: its agents draft analyst work product for review by a qualified professional, and you are responsible for verifying outputs.